A support-desk developer named Amara keeps a running summary of each customer chat, but she regenerates it after every message, even for two-line exchanges. She wants a rule for when a first summary is worthwhile and when to refresh it.

The instant compaction pattern in the Claude Cookbook recipe "Session memory compaction" (Anthropic Python SDK, `claude-sonnet-4-6`) uses two token thresholds for this summary, which it calls session memory. The first one is created when none exists and the context reaches `min_tokens_to_init`, 7,500 by default in the `InstantCompactingChatSession` demo class. Refreshes happen only once memory exists and the tokens added since the last update reach `min_tokens_between_updates`, 2,000 by default.

```python
def _should_init_memory(self) -> bool:
    return (
        self.session_memory is None
        and self.current_context_window_tokens >= self.min_tokens_to_init
    )

def _should_update_memory(self) -> bool:
    if self.session_memory is None:
        return False
    tokens_since = self.current_context_window_tokens - self.tokens_at_last_update
    return tokens_since >= self.min_tokens_between_updates
```

These defaults are low for demonstration; in production Amara would use higher values.